**Already upgraded, but the worker signing key is still the old one**

You can still replace the worker token signing key after upgrading self-hosted Claude Managed Agents on Docker Compose. Working in the running stack's directory throughout, stop running work, stop the server with `docker compose stop cma-server`, and delete the stored key:

```bash
echo "DELETE FROM store_config WHERE key = 'worker_token_key';" \
  | docker compose exec -T postgres sh -c 'psql -U "$POSTGRES_USER" -d "$POSTGRES_DB"'
```

Then start the new release again. When this is done mid-upgrade instead, the commands run from the old Compose directory, where releases 0.15.0 and earlier name the service `cma-onprem`.